How hard Claude works on a given task is something a developer can decide. The Claude Platform provides a setting for that choice, and its name is effort. Anthropic lists it alongside batch processing, prompt caching and the advisor strategy, the last of which is in beta.